An animation studio is migrating every Slack channel's Claude sessions to a new environment. The script works until it reaches the rendering channel, where it gets `400` with `runner_pool_restricted`. Clearing the old value first fails the same way.

That channel is on a restricted pool, a self-hosted runner pool that only some members may use. The Claude Tag API (beta, Claude Enterprise organizations only) guards `environment_id`, the setting for where sessions run, in both directions. It returns `400` with `runner_pool_restricted` when a request puts a channel or workspace on a restricted pool, and also when a request changes or clears the environment of one that is already on such a pool.

If the refused request also set the channel up, the `error_code` is `slack_channel_set_up_settings_refused` instead. The studio's script should skip the rendering channel and leave the move to an organization owner, who does it in claude.ai.